**Finish setup** next to **Approved** is the Enterprise Frontier Safeguards (EFS, beta) outcome that leads directly on to setup. Two other approval messages in Anthropic's Verification Portal don't open the EFS terms. **Setup isn't open for this organization yet** means that you're approved but this organization can't accept the terms. **You're approved** with **Set up organizations** means that the terms aren't open to your company, although the data retention exemption (supported Covered Models under Legacy zero data retention) is still available in Finish setup where Legacy ZDR applies. For EFS in either case, click **Contact support**.